**How should I title my pull request to the Claude Cookbooks repo?**

The Claude Cookbooks contributing guide (CONTRIBUTING.md in the anthropics/claude-cookbooks GitHub repository) asks for pull request titles in conventional commit format. That is the same pattern it prescribes for commit messages:

```bash
# Format: <type>(<scope>): <subject>
```

The type is one of `feat` (new feature), `fix` (bug fix), `docs` (documentation), `style` (formatting), `refactor` (code restructuring), `test` (tests), `chore` (maintenance) or `ci` (CI/CD changes). The guide's example commit messages show the shape, such as `feat(skills): add text-to-sql notebook` and `docs(readme): update installation instructions`. A pull request title follows that same form.